Issuing an invoice or sending out a signature link alters something, so Claude asks the user's permission first, as it does before any other change. Tools that only read data are called with no such question. This is the approval rule that the Claude marketplace listing states for Legistry, the connector for formation, bookkeeping and taxes of German GmbH and UG companies.